**Q: I maintain the event handler for our Claude Managed Agents integration. With async tools, do I get new event types for scripts? Can I still assume a result follows right after its call?**

A tool call that runs in a session with async tools (beta) emits the same types of events as in any other session. No event shows a script, the short program that the agent writes to call tools, and none shows a script's output. What does change is ordering. Because the agent keeps working while a call runs, events from its other work can land between a call and that call's result. Handler logic that treats the next event after a call as its result needs to change.